The orchestration mode example for the Claude API demonstrates four patterns that carry over unchanged to a production harness. They are mode reminders (mid-conversation system messages about the mode's state), standing consent in the tool description (permission to run workflows without asking first), journaling, and a verification wave (a second round of subagents that checks the first round's results). Only the execution substrate around these patterns becomes more robust.